Dmitri administers a fleet of Linux machines that host his organization's Claude Code sessions. His startup script simply types `claude`, and he notices that some hosts have more than one copy installed, so he can't tell which one the script picks.

Claude Code self-hosted environments, in public beta on Team and Enterprise plans, remove the guesswork. Wrapper scripts, which run inside the session before Claude starts, receive the absolute path to the runner's own binary in the `CLAUDE_RUNNER_CLAUDE_BIN` environment variable. Dmitri should call that path instead of a PATH-resolved `claude`:

```bash
"$CLAUDE_RUNNER_CLAUDE_BIN" self-hosted-runner decode-token
```

The `decode-token` subcommand, which verifies the session token's signature and expiry and prints its claims as JSON, then runs on the same binary that the runner itself uses.